**Web server testing in the Claude Desktop app**

The Claude Desktop app bundles the ability to automatically start web servers and test them in a built-in browser, which gives Claude a way to verify web work. People who run Claude Code in the CLI or in VS Code have two choices: set up something similar using the Claude Code Chrome extension, or use the Desktop app directly.